**Shouldn't `iss` in a SPIRE token be my trust domain? I want to be sure before federating with the Claude API.**

For Anthropic's Workload Identity Federation, `iss` should be the URL of the SPIRE OIDC Discovery Provider that you registered as the federation issuer, for example `https://oidc-discovery.prod.example.com`. SPIRE Server fills it from the `jwt_issuer` setting. The trust domain appears in `sub` instead.

Check three claims in the decoded JWT-SVID, SPIRE's signed identity token:

- `iss` equals the registered discovery provider URL.
- `sub` is the workload's SPIFFE ID, such as `spiffe://prod.example.com/ns/inference/sa/worker`.
- `aud` contains `https://api.anthropic.com`.

Once those line up, try the token exchange. You'll know it worked when the response carries an `access_token` that begins with `sk-ant-oat01-`.